**Q: We set up our own encryption key for Claude last week, and a feature we used before has stopped working. I've been chasing a bug in our code for two days. Could the key be related?**

It could be. Customer-managed encryption keys (CMEK) turn off some features, so what looks like a regression may be one of the features that CMEK disables. Anthropic keeps two separate lists of them, one for Claude Platform and one for Claude Enterprise. Look up your feature in the list for the product you use before debugging further. If nothing in the CMEK troubleshooting causes fits your situation, contact your Anthropic account team.